**Q: I assumed `stats-cache.json` was a throwaway cache since it has "cache" in the name. Same for `usage-data/`. Can I delete both without losing anything?**

You can delete them, but you do lose data. `~/.claude/stats-cache.json` holds the aggregated token and cost counts that Claude Code's `/usage` command displays, so deleting it loses the historical totals shown by `/usage`.

The `~/.claude/usage-data/` directory belongs to a different command, `/insights`. Removing it loses your past `/insights` reports along with the cached analysis data used to build them.

Keep `stats-cache.json` if you want your `/usage` history, and keep `usage-data/` if you want earlier `/insights` reports.